**Federation Issuers endpoints in the Claude API**

The Federation Issuers endpoints are a group of five Claude API operations that share the base path `/v1/organizations/federation_issuers`. They let a caller create a federation issuer, list the existing ones, get a single issuer, update it and archive it. Creating and listing use the base path directly, while the other three add the issuer's ID to it.

```
POST /v1/organizations/federation_issuers
GET  /v1/organizations/federation_issuers
GET  /v1/organizations/federation_issuers/{federation_issuer_id}
POST /v1/organizations/federation_issuers/{federation_issuer_id}
POST /v1/organizations/federation_issuers/{federation_issuer_id}/archive
```

All five require an OAuth access token with the `org:admin` scope.